An agronomist connected her university's compute server and asks Claude to fit crop-yield models on it. Claude answers that this chat can't use the machine.

In Claude Science (in beta, on paid Claude plans), a server, lab machine, or cluster that you connect counts as your own compute. When Claude says the chat can't use that machine, the fix is to start a new chat on claude.ai in a browser. She opens `https://claude.ai`, begins a fresh chat there, and repeats her request.

This differs from the case where the machine is missing from the list or stops responding. That problem is handled on the machine itself, by running the **Add compute** command again.